An API key created in one Claude organization can read the effective settings of another organization in its hierarchy through the Compliance API, using `GET /v1/compliance/organizations/{organization_id}/settings`. In that situation, where the key was not created in the organization being requested, the response may leave out `smart_reports_attribution_enabled`. Treating the missing entry as "off" would be a mistake, because absence does not carry that meaning for this setting.